Years ago, someone at a museum audio-guide company set a logging variable to `stdout` on the host that runs its script-writing agents. It never had any effect, so nobody removed it. The team now plans to move from release 0.18.0 to 0.20.0 and is reviewing old settings first.

That variable, `OTEL_LOGS_EXPORTER`, matters for this upgrade of self-hosted Claude Managed Agents. Release 0.18.0 ignores it, which is why the stray value stayed harmless. Release 0.20.0 reads it and accepts only `otlp`, `console`, or `none`. Any other value, `stdout` included, keeps the server from starting.

The company has no plan to export the server log, so the developer unsets `OTEL_LOGS_EXPORTER` in the new release's settings. A team that does want the log in its OpenTelemetry collector would use `otlp`, knowing that the exported lines can identify people.